**Recording that an account is on hold**

Olu manages accounts for a freelance marketplace whose proposal helper uses the Claude API. While registering existing members, he finds three groups: members in good standing, members on a temporary hold, and members the marketplace has shut out.

A Claude API user profile, the record of a customer that a platform serves, stores this in `external_user_details.account_status`. It describes the entity's account on the platform and has three values. `active` means the platform has neither restricted nor barred the account. `suspended` means the platform has restricted it and may restore it. `blocked` means the platform has barred it. For a member on hold, Olu sends this to `POST /v1/user_profiles`:

```json
{ "external_user_details": { "account_status": "suspended" } }
```

The field is optional. The legacy `user-profiles-2026-03-24` and `user-profiles-2026-08-18` beta headers do not accept `external_user_details`.